Scope is the property of a personal or service account key on Claude Platform that sets where it works: in one workspace, or across the organization. When the key is created to replace a legacy workspace key, scope it to the old key's workspace. The exception is an integration that needs more than one workspace. A key scoped to one workspace works only there, and its requests can leave out the `anthropic-workspace-id` header. A key scoped to the organization must send that header on each Claude API request.